An e-commerce company's inventory agent on Claude Sonnet 5.5 writes several explanatory paragraphs at each step. Nobody reads them, and the Claude API bill grows with every long-running job.

The fix is to ask for shorter answers in the prompt, for example one line per step. Two things make length expensive. Output tokens cost five times input tokens on Claude Haiku 5.5, Claude Sonnet 5.5, Claude Opus 5.5, Claude Fable 5.2, and Claude Fable 5.1. And in an agent loop, where the conversation builds across turns, every token the model writes comes back as input on every later turn. An early paragraph is paid for once as output and then repeatedly as input. Lowering `max_tokens`, the cap on one response, is no substitute: the model cannot see it, and turns that needed the room are discarded and still billed.